Aiko, an automation engineer, is adding a tool to Anthropic's Python SDK that opens a document on disk, edits it, and saves it. The tool also has to work in asynchronous code. She wants to know what reviewers expect before she writes the reading and writing parts.

The `CLAUDE.md` guide in the anthropics/anthropic-sdk-python repository lists "Careless file I/O in tools" among its common mistakes, under validation and safety. It sets three rules:

- Read and write exact bytes.
- Go through `_secure_fs.py`.
- In async paths, move blocking work to a thread with `run_sync`.

For Aiko, that means her tool handles the file's contents as exact bytes and routes its file access through `_secure_fs.py`. In the async version, she hands the blocking reads and writes to `run_sync`, which puts that work on a thread.